A game studio reaches Claude through two clouds: its dialogue-writing tool runs on Amazon Bedrock, and its localization pipeline runs on Claude Models on Google Cloud (Google managed). The studio wants both set up so that Anthropic doesn't retain prompts and responses, and a developer wonders whom to ask.

The offering is Enterprise Frontier Safeguards (EFS), in beta, which provides Zero Data Retention to eligible organizations using Claude's most capable models. The contact differs by platform. On Claude Models on Google Cloud (Google managed), access comes through the organization's Anthropic account team, so the localization request goes there. On Amazon Bedrock, access comes through AWS, so the request for the dialogue tool goes to AWS. The studio ends up making two requests to two different parties.